**Planning seats for Claude Code on Console or a cloud provider**

An organization that connects Claude Code through Microsoft Foundry, Google Cloud's Agent Platform, Amazon Bedrock, or Claude Console has an extra question to settle: do developers need Claude for Teams or Enterprise seats as well? The reason is that five features are available only with a Claude subscription. Those features are the Chrome extension, Remote Control, Code Review, cloud scheduled tasks, and cloud sessions.